Two tickets landed in the same sprint at a wine importer. The first asks for a one-paragraph tasting note each time a bottle is added to the catalog. The second asks for an agent that works through supplier price lists, reconciles them with stock records and drafts reorders over a long run.

Claude Platform has a different answer for each. The tasting note is one request and one reply, and the Messages API, which is direct access to Claude models, is best for single-turn responses and low-level control. The reconciliation job is a complex, long-running agent, the kind of work Claude Managed Agents is best for. Claude Managed Agents is a prebuilt agent harness that runs on managed infrastructure, so the team starts from an existing harness instead of writing one.